**Why SDK code for organization webhooks sets no beta header**

This Python SDK call manages a beta feature of the Claude API, yet it never mentions a header:

```python
import anthropic

client = anthropic.Anthropic()

endpoints = client.beta.organization.webhooks.list()
```

The SDK attaches the required header on your behalf, and the CLI does the same. If you port the call to your own HTTP client, you must send it yourself on each Admin API request to `/v1/organizations/webhooks`. The header is `anthropic-beta: webhooks-2026-10-07`.